**Where the Claude Code advisor runs**

Claude Code's advisor tool, which lets Claude consult a second, typically stronger model during a task, runs server-side on Anthropic's infrastructure as a server tool. Subscription accounts and API-billed accounts can both use it. The tool is deprecated, and its behavior, pricing, and availability may change. It also depends on the platform: it needs the Anthropic API, Claude Platform on AWS, or Claude Models on Google Cloud (Anthropic managed).